Omar, a release engineer, has a GitLab job that holds an identity token, yet Claude Code still needs ordinary AWS credentials. He was about to paste in his personal keys.

The Amazon Bedrock job example for Claude Code GitLab CI/CD (beta, maintained by GitLab) exchanges the job's OIDC token, `GITLAB_OIDC_TOKEN`, for temporary credentials at runtime. Its `before_script` writes the token to a file, assumes the IAM role whose ARN is in `AWS_ROLE_TO_ASSUME` for 3600 seconds, and extracts three values with `jq`:

```yaml
- export AWS_WEB_IDENTITY_TOKEN_FILE="/tmp/oidc_token"
- printf "%s" "$GITLAB_OIDC_TOKEN" > "$AWS_WEB_IDENTITY_TOKEN_FILE"
- >
  aws sts assume-role-with-web-identity
  --role-arn "$AWS_ROLE_TO_ASSUME"
  --role-session-name "gitlab-claude-$(date +%s)"
  --web-identity-token "file://$AWS_WEB_IDENTITY_TOKEN_FILE"
  --duration-seconds 3600 > /tmp/aws_creds.json
- export AWS_ACCESS_KEY_ID="$(jq -r .Credentials.AccessKeyId /tmp/aws_creds.json)"
- export AWS_SECRET_ACCESS_KEY="$(jq -r .Credentials.SecretAccessKey /tmp/aws_creds.json)"
- export AWS_SESSION_TOKEN="$(jq -r .Credentials.SessionToken /tmp/aws_creds.json)"
```

Omar must install `jq` and `aws-cli` first and declare the token in an `id_tokens:` block.